Vambe faced three technical barriers before it integrated Claude, according to the Claude Platform case study on the Chilean startup. First, previous AI models lost context mid-conversation, repeated information or struggled with regional language variations. Second, other models could not deliver the nuanced judgment needed for lead qualification, meaning telling a customer ready to buy from one just browsing. Third, as the platform began updating CRMs, processing payments and scheduling appointments, Vambe needed a model that could reliably follow complex instructions without errors.